Was a call let through, held for approval, or refused? In the Claude Managed Agents beta, the answer sits on the call's own event, whether the call went to an agent toolset tool (`agent.tool_use`), an MCP tool (`agent.mcp_tool_use`), or a custom tool (`agent.custom_tool_use`). Whatever policy applied, one field reports `"allow"`, `"ask"`, or `"deny"`, and that field is `evaluated_permission`. Clients on Amazon Bedrock should expect it to be missing from custom tool events when none of the agent's custom tools sets a `permission_policy`.